On the Claude API, the Messages API supports per-message effort in beta for Claude Fable 5.2, Claude Mythos 5.2, Claude Fable 5.1, Claude Mythos 5.1, Claude Opus 5.6, Claude Opus 5.5, Claude Opus 5, Claude Sonnet 5.6, Claude Sonnet 5.5 and Claude Haiku 5.5. Per-message effort uses a `system` message to set a new effort level for later turns of a conversation. Models outside this group of ten, such as Claude Fable 5, return a 400 error.